Understanding the existing code, settling requirements and thinking through architecture all come ahead of jumping into code when a feature is built systematically, and quality reviews take place on both sides of implementation. A seven-phase workflow that guides a user through those activities is available as Feature Dev, a plugin in the Claude marketplace.